# Worked Example: Finding Where a Slow Claude Request Spent Its Time

A support team reports that its "summarize ticket" button is sometimes slow. The feature sends a Messages API request through the Anthropic SDK. Claude uses a server tool, which the API runs, and a client tool that looks up order history, which the SDK's tool runner executes.

The team turns to OpenTelemetry (OTel), a vendor-neutral standard supported by most observability platforms. The Claude API and the Anthropic SDK can trace Messages API requests, tool uses, and Managed Agents sessions with it, and the results appear in the observability platform the team already runs. In OTel terms, the complete record of one request passing through the system is a *trace*. Each step inside it, such as one model request or one tool use, is a *span*.

**First attempt: SDK tracing only.** The trace shows the Messages API request and the order-history tool, because SDK tracing records client tools run by the tool runner. The server tool is absent, and so are the individual model runs within the request. Only API tracing captures those.

**Second attempt: API tracing only.** Now the server tool and each model run are visible, but the order-history lookup has disappeared, since API tracing does not record client tools.

**Third attempt: both.** The two kinds of tracing can run separately or together. Together, they place the request's SDK spans and API spans in one trace and capture everything that either one captures. The team can compare the model runs and both tools side by side.

The Claude request can also be seen inside the application's own traces, linked to the feature or user that sent it, so the engineers can tie a slow request to the summarize button.